A chess-coaching app gets "how does the knight move?" in one message and a tangled rook endgame in the next. Its developer wrote a function that counts the pieces on the board and guesses how many tokens of reasoning to allow. The guess is often wrong, since a position with five pieces can be harder than one with twenty.

Adaptive thinking on the Claude API removes the need for that function. It is the option for developers who want Claude to control when to think and how much. The request includes:

```
thinking: {type: "adaptive"}
```

Claude then determines the thinking depth for each request separately, so the rules question and the endgame don't have to share one setting. There is no token budget to tune. Before deleting the piece counter, the developer confirms that the app's model supports adaptive thinking.